**Decision guide: allow or deny a paused tool call in Claude Managed Agents (PHP)**

In a Managed Agents session (beta), an agent's permission policy can hold a tool call until the client rules on it. Three questions cover what a PHP event loop has to do.

*Is this call waiting on me?* Look at events of type `agent.tool_use` and `agent.mcp_tool_use`. The call is paused when `$event->evaluatedPermission === 'ask'`. Two policies produce that value: `always_ask`, and `auto` in the case where it arrives at no determination. A loop serving an `auto` agent therefore needs the check too.

*Who decides?* Your own code does. The usual shape is a function that you write, such as `approve($event)`, and its behavior depends on the situation:

- A person is present: put the question to them and return their answer.
- Your application has a rule of its own: apply it.
- Nobody is watching the run: deny.

*How is the verdict delivered?* Send a tool confirmation event back to the session. The class is `ManagedAgentsUserToolConfirmationEventParams` in the namespace `Anthropic\Beta\Sessions\Events`. Its `result` is either `'allow'` or `'deny'`, and `toolUseID` is the ID of the tool-use event that paused.

```php
use Anthropic\Beta\Sessions\Events\ManagedAgentsUserToolConfirmationEventParams;

if (in_array($event->type, ['agent.tool_use', 'agent.mcp_tool_use'], true)
    && $event->evaluatedPermission === 'ask') {
    $client->beta->sessions->events->send(
        $session->id,
        events: [
            ManagedAgentsUserToolConfirmationEventParams::with(
                result: approve($event) ? 'allow' : 'deny',
                toolUseID: $event->id,
            ),
        ],
    );
}
```

The confirmation uses the same `events->send()` method and the same `events:` array as a user message.